Can a smaller Claude model working hard undercut a smarter one that is barely trying? An eval-driven cost search gets to ask this after a tier first fails the quality floor and then passes with more effort. The passing cell is now the incumbent at cost c*, and cells one tier below remain eligible for testing if their projected cost is lower than c*. Nowhere else does the walk over the model × effort grid branch. These tests of tier k-1 after a fail-then-pass on tier k are called overlap probes.